**States and transitions of a sign-in connection**

The link between an app and one user's Claude account can be modeled as two states, *not linked* and *linked*. In Sign in with Claude, the linked state is represented by a sign-in connection: Anthropic's record of a lasting link, which lets the app obtain new ID tokens without asking the user to sign in again. Offline access is the permission a user approves so that the app keeps its access. The table covers sign-ins that ask only for sign-in scopes.

| Starting state | Event | Result |
| --- | --- | --- |
| Not linked | Sign-in without offline access | Still not linked; no connection is made |
| Not linked | Sign-in with offline access approved | Linked; Anthropic makes a connection |
| Linked | Token refresh | Still linked; the new tokens belong to the same connection |
| Linked | Sign-in with offline access | Same connection ID, new scopes; the earlier tokens end |
| Linked | Sign-in without offline access | Connection and tokens unchanged |
| Linked | Unlink | Not linked; this can't be undone |

Two consequences follow for implementation. Because a repeat sign-in with offline access ends the earlier tokens, an app keeps only the newest refresh token for each user. And because an unlink is final, the way back to *linked* is a fresh sign-in with offline access approved, which produces a new connection instead of restoring the old one.

The model has no *blocked* state. Unlinking leaves the user's `sub`, an ID token claim, as it was and doesn't stop further sign-ins. An app that needs such a state adds it by blocking that `sub` itself.

Signing in with Claude is a Beta Service. Its endpoints, parameters, and behavior can change during the beta, and it might not be suitable for production use.